Who supplies the interface is a difference between two Zoom SDKs. Building the whole UI from scratch is the model of the Zoom Video SDK. Taking Zoom's existing UI as the base and customizing it is the model of the Zoom Meeting SDK. The distinction is noted in `build-zoom-meeting-sdk-app`, the Meeting SDK reference skill of the Zoom plugin in the `anthropics/knowledge-work-plugins` repository.